# Letter to a new teammate: why our coding agent has one shared prompt

Welcome aboard. You asked why Claude Sonnet 5.5 and Claude Opus 5.5 share a single `system` prompt and tool list in our Claude API agent, when separate ones would read better.

We replay `thinking` blocks between turns. A model that reads a block also runs the prefix check on it, confirming that the earlier conversation hasn't changed. Opus 5.5 reads Sonnet 5.5's blocks, so it checks them. Two prompts that never change are still different from each other, and that difference is a break. On 2026-12-16 on the Claude API in `"error"` mode, going from Sonnet 5.5 to Opus 5.5 with per-model prompts or tool sets returned a 400 at the switch. Starting on Opus 5.5, visiting Sonnet 5.5 and coming back returned a 400 at the return. Sonnet 5.5's block was the one that failed both times. `"drop_block"` mode drops just the other model's blocks instead.

Our rule follows: where one model checks another's blocks, both get the same `system` and `tools`. A model outside such a pair can have its own, held constant over its turns.

Normally, guidance for one model goes into an appended `role: "system"` message stating that it replaces the last model's instructions. Our router switches inside tool loops, though, and Sonnet 5.5 can ignore such messages there. That is why the shared prompt holds a labeled set of instructions for each model.

Routing is a separate question. When a route leads to a model that cannot read the earlier blocks, we either accept that those turns lack the reasoning, or keep the conversation on the producing model and switch between conversations.